**Forum thread: our Vault login is neither AppRole nor Kubernetes**

*Question.* We run the self-hosted Claude Managed Agents server directly on a host and want vault credential secrets kept in HashiCorp Vault. Our Vault team uses a login method other than AppRole or Kubernetes. Can the server still connect?

*Accepted answer.* Yes, through `token_file`. A `secret_store` block of `type: hashicorp_vault` takes an `address`, a `prefix`, and exactly one of three login methods:

- `approle`, where the server presents a `role_id` together with a secret ID that it reads from `secret_id_file`
- `kubernetes`, where it presents the server pod's service account token
- `token_file`, where it reads a token that Vault Agent has written to a file

On a host, with Docker Compose, or with the server Helm chart, `approle` is the method to use when your Vault allows it. Since yours requires something else, run Vault Agent beside the server and have it write its token to the path in the settings file:

```yaml
secret_store:
  type: hashicorp_vault
  address: https://vault.internal:8200
  prefix: cma-server/prod/
  token_file: /run/vault/token
```

Leave out `approle` and `kubernetes`, because only one method can be set.

Before the server's first start, check the result on that same host, with the server's environment:

```bash
./cma-server validate-store -config /etc/cma-server/config.yaml
```

Repeat the check whenever the policy changes.

*Follow-up.* What if we later move to Docker Compose?

*Reply.* The check then runs inside the server's container. On Arm, write `linux_arm64` in place of `linux_amd64`:

```bash
docker compose exec cma-server /opt/cma-server/bin/linux_amd64/cma-server validate-store -config /etc/cma-server/config.yaml
```